**We don't have anyone titled "Claude spend owner." Don't we need five separate people with the right titles before deploying Claude Enterprise?**

No. One person may own several of the five Claude Enterprise rollout decisions (Structure & Identity, Access, Governance, Spend, Visibility), or each may have a different owner. Which arrangement fits depends on your company's size and rollout strategy.

Titles are a poor guide because they vary too much from one company to the next, and some of these roles, including a "Claude spend owner," may never have existed at your company. Look at what the role requires: what the person is accountable for and what they can commit. For Spend, that means finding someone who can commit budget for the rollout.